**Learning how Claude aliases and pinned snapshots work**

Someone writing `claude-opus-5-5` into an application to call Claude Opus 5.5 on the Claude API may want to understand how such identifiers work, and what aliases and pinned snapshots are. Claude Platform treats all three topics together. The explanation of IDs, aliases, and pinned snapshots is on the page titled "Model IDs and versioning", available at https://platform.claude.com/docs/en/about-claude/models/model-ids-and-versions.